**Q: What network configurations work for an Azure vault used with Claude CMEK? Our network team wants the options in one place.**

For a Claude customer-managed encryption key (CMEK), public network access on the Azure Key Vault must be `"Enabled"`, because private endpoints aren't supported. The network default action (`properties.networkAcls.defaultAction`) then has two acceptable states:

- `"Allow"`.
- `"Deny"`, provided that Anthropic's outbound IP addresses are listed in the vault's `ipRules`.

The `"Deny"` option affects your own work too. The `az keyvault key` commands you run during setup, such as creating the key or adding its tag, have to come from an address the vault allows. Plan where those commands will run before you start.